An alert rule for a drone-survey reporting assistant on Claude Fable 5.1 fires when mismatch log lines exceed a threshold per hour. Long sessions trip it constantly, while a new bug that touches many short sessions slips under it.

Volume is the wrong signal for preserved thinking on the Claude API. One edit to an earlier turn invalidates every `thinking` block after it, and the same stale block fails again on each later request that replays it. A raw count therefore overstates the damage from a single broken conversation. The production alert should key on the first `prefix_binding_mismatch` entry in each conversation and ignore how many entries follow. In practice the assistant tracks which conversations have already reported one and alerts only on a conversation's first entry, which shows that the conversation broke and at which turn.